Impatient to see a draft, the head of legal at a logistics firm asks why he must answer four questions before Claude writes a word to a carrier that lost a shipment. The questions come from the `demand-draft` skill in the litigation-legal plugin of Anthropic's claude-for-legal repository, and they cover the posture for the matter: tone, response window, marking and signer. They come first because the letter is built from them. The answers drive five things: the verb choice that sets the tone, the consequence language, the presence or absence of a `Without prejudice` header, the signature block, and the compliance deadline. The skill treats these as matter-level choices, so if the intake did not record them, Claude is told to capture them from him now instead of using a practice-level default.